Session creation in Claude Managed Agents, `client.beta.sessions.create()` in the TypeScript SDK, accepts nine parameters and insists on two of them. `agent` points to an agent that already exists, and `environment_id` names the environment, a template for provisioning the container where tools run. The call is valid without `title`, `resources`, `initial_events`, `vault_ids`, `budget`, `async_tools` and `metadata`.

```ts
const session = await client.beta.sessions.create({
  agent: agent.id,
  environment_id: environmentId,
});
```